Porting a deployment request between platforms means editing three things in the example: the address, the credentials and the way the workspace is named. A workspace header, `anthropic-workspace-id`, is used on Claude Platform on AWS; a path segment does that job on Google Cloud (Anthropic managed); the direct Claude API example omits the workspace. The JSON body, `anthropic-version: 2026-10-21` and `anthropic-beta: managed-agents-2026-04-01` stay unchanged across these examples of Create Deployment, a Managed Agents beta endpoint.